A cloud engineer routes her company's Claude Desktop traffic to Amazon Bedrock through a VPC endpoint. After a December update she finds that experimental Claude Code features are active, although she never touched any setting for them.

That follows from the managed setting `toolSearchEnabled`, which she had left unset. Claude Desktop v19.56994.1 (2026-12-22, also covering 19.56994.0) changed what unset means: tool search and Claude Code's other experimental betas are on where the base URL of Amazon Bedrock or Vertex AI is Amazon's or Google's own host. A VPC endpoint counts as such a host, so her deployment qualifies.

Two conditions matter here: the setting has no value, and the base URL points to the provider's own host. To keep the betas on she leaves the key unset; to avoid relying on this default she sets it explicitly.